**Reading two numbers in Anthropic's cybersecurity case**

Two figures stand out on Anthropic's cybersecurity solutions page. They measure different things and are attributed differently.

| Figure | What it measures | Attribution |
|---|---|---|
| 97% faster | Speed of resolving security threats | Customer story about Cogent, using Claude |
| 500+ | High-severity vulnerabilities found | Anthropic's report about Claude Opus |

The first is a speed result for one customer. The story's headline reads "Cogent resolves security threats 97% faster with Claude". It concerns Cogent's experience and names no particular Claude model.

The second is a discovery count. Anthropic says Claude Opus found 500+ high-severity vulnerabilities, and that these flaws had survived decades of scrutiny and automated analysis. The figure is given for Claude Opus with no version number beside it.

A discovery count raises the question of what happens to flaws once a model finds them. For open-source software, Anthropic's stated practice is to disclose vulnerabilities responsibly when Claude finds them. Disclosure is one of three measures the company lists for supporting open-source security. The other two are extending access to capable models and funding the foundations behind critical open-source software. Anthropic's reasoning is that the internet runs on critical software whose maintainers have limited resources.